On the Team plan, a member might open `claude.ai/oncall`, make an organization-wide change, and find that it didn't save. Opening the page and running setup are allowed for every member of a Team organization, but an organization-wide change is kept only when the member's account is permitted to make it. This is how access works on Team for Claude Tag on-call, Claude's Slack incident-response feature, which is also offered on the Enterprise plan under different access rules.